Cirra AI Salesforce Admin is a plugin in the Claude marketplace on claude.com. Its listing describes it in one line: "Salesforce admin plugin for use with the Cirra AI MCP Server." The plugin includes a connector, a link to an outside service, which is named Cirra AI and connects to mcp.cirra.ai. An "Add to Claude" button appears on the plugin's marketplace page.